**Budgeting for the words in a PDF**

Planning spend on PDFs sent to Claude needs no line item for the file format: there is no PDF fee, and tokens are charged at standard Claude API pricing. What varies is volume. Depending on how dense its content is, a page's extracted text usually takes between 1,500 and 3,000 tokens. That figure is the text token cost, and the tokens for each page's image are added to it.